**Q: Doesn't `succeeded` mean Claude finished the answer?**

My Go service reads Claude Message Batch results and files everything marked `succeeded` as done. We recently enabled Resumable Messages. A teammate says this logic now has a hole.

**A:** Your teammate is right. With Resumable Messages (beta, header `resumption-2026-10-08`), `succeeded` results are exactly where paused requests show up. After the batch ends, inspect each such result's message. In JSON, a paused request includes these fields:

```json
"stop_details": {
  "resumption": { "type": "available", "token": "Er0BCkYIBxgC..." }
}
```

When `resumption` is present with `type` equal to `available`, the request paused, and `token` holds the resumption token for continuing the turn. Go and C# spell the fields `StopDetails`, `Resumption` and `Token`. Java and PHP use `stopDetails` for the outer field.